**We have a dashboard counting `age_verified` events, and new ones have stopped coming in. Did our integration break?**

The activity type itself explains it. `age_verified`, which meant that a user's age was verified, is retired in the Compliance API. The activity feed at `GET /v1/compliance/activities` no longer records age verifications, so no new activities of this type are written.

Your history remains available, because `age_verified` activities recorded earlier are still returned. Keep the type in your parser so that those older records are handled, but don't treat a lack of recent ones as a measure of current age verification.